Invented job names were one failure seen when a long-running Model Context Protocol (MCP) job was split by hand into `create` and `get` tools. A code migration team found that the unnamed model in its setup would hallucinate names unless it had first listed the jobs. Checking every tool of a large toolset for this behavior takes much time and is prone to error. The report appeared in SEP-1686 (Tasks), created 2025-10-20 and kept as a historical record of the experimental tasks feature in the `2025-11-25` specification.